Customers of a solar-installation quoting site keep refreshing the page while they wait, convinced that it has frozen. The quotes come from an agent on Claude Managed Agents, and the front-end developer has been showing a fake timer that counts down from a guessed number. A colleague suggests printing the agent's reasoning on screen instead.

A real signal exists to replace the timer. A Managed Agents session emits an `agent.thinking` event that signals progress, so the app can listen for it and show a short status line of its own, such as "Working on your quote."

The colleague's idea can't be built from that event. `agent.thinking` carries no thinking text, so the app has nothing in it to read, store, or display as Claude's reasoning. Any words shown to the customer when the event arrives have to be written by the developer.